An event photography service runs different Claude models in its gallery search, invoicing and scheduling tools. The lead developer wants all three to batch their lookups into scripts and needs to know which models must change.

The feature is programmatic tool calling, in which Claude's code calls a developer's tools from a code execution container. It works with these models:

- Sonnet: `claude-sonnet-5-6`, `claude-sonnet-5-5`, `claude-sonnet-5`, `claude-sonnet-4-6`
- Opus: `claude-opus-5-6`, `claude-opus-5-5`, `claude-opus-5`, `claude-opus-4-8`, `claude-opus-4-7`, `claude-opus-4-6`, `claude-opus-4-5-20251101`
- Haiku: `claude-haiku-5-5`
- Fable: `claude-fable-5-2`, `claude-fable-5-1`, `claude-fable-5`
- Mythos: `claude-mythos-5-2`, `claude-mythos-5-1`, `claude-mythos-5`, `claude-mythos-preview`

Requests also need the code execution tool at version `code_execution_20260120` or later. A tool still running on Claude Haiku 4.5 has to move to a listed model, since Haiku 4.5 accepts that tool version but doesn't support the feature.